A live-radio producer's tool drafts presenter links between songs. It is meant to drop to normal speed the moment quick output is rate limited, but the error handler fires only after a noticeable pause.

The pause comes from the Anthropic SDK, which by default retries a fast mode (`speed: "fast"`) `429` up to two times before raising. Setting `max_retries` to `0` on the initial fast request skips those retries, so the error surfaces at once. In Python:

```python
client = anthropic.Anthropic()
params = dict(
    model="claude-opus-5-5",
    max_tokens=1024,
    messages=[{"role": "user", "content": "Write a link into the weather"}],
)

try:
    message = client.with_options(max_retries=0).messages.create(speed="fast", **params)
except anthropic.RateLimitError:
    message = client.messages.create(**params)
```

One side effect needs handling: `0` also disables retries for other transient errors, such as overloaded and internal server errors. The tool's own code must resend the request after those, which this snippet doesn't yet do.